A practice owner who dislikes interruptions wants to know when her meeting prep will stop to ask which saved portfolio the risk figures should use.

The `/pre-meeting` skill in Anthropic's Claude for Financial Advisors plugin asks only when there is a real choice. With exactly one current match, Claude says which one it is using and asks nothing. With nothing saved, it builds one once the advisor agrees to the save.

With several plausible candidates, or one that predates the review period, Claude shows each by name and date and asks once: analyze one, save a new one from today's holdings, or skip the analytics. The wording ends: "…, save today's holdings to your [platform] library as "[name]" (I can't delete it afterwards, and picking this is your OK to save it), or leave the analytics out of this prep?" An advisor who picks the save isn't asked again.